A statistician on an investigations team wants to know what baseline a provider's billing volume is measured against, and how often those baselines are refreshed.

The fraud-detection skill in anthropics/healthcare draws its utilization and enrollment tables from the data.cms.gov catalog. Detector D7 uses two groups: Part B utilization benchmarks (`partb_by_provider*`, `psps`, `partb_by_geography`), released annually, and PECOS enrollment plus a specialty map (`ffs_enrollment`, `taxonomy_crosswalk`), released monthly. Detector D15 uses annual DMEPOS utilization in `dmepos_by_supplier` and `dmepos_by_referrer`. Detector D16 uses annual Part D prescribing data in `partd_by_provider`. Detector D17 uses `market_saturation_county`, which sets provider density against beneficiaries and is semiannual.

The three utilization datasets therefore change once a year, the saturation table twice a year, and the enrollment tables every month.